**`claude plugin validate` warning for an unquoted `${CLAUDE_PLUGIN_ROOT}`**

`claude plugin validate` began warning, in Claude Code 2.1.281, when a shell-form hook leaves `${CLAUDE_PLUGIN_ROOT}` unquoted. The unquoted form breaks on plugin paths that contain spaces.

```
${CLAUDE_PLUGIN_ROOT}      unquoted
"${CLAUDE_PLUGIN_ROOT}"    quoted
```

That release also improved plugin hook-failure errors, which were changed to name the offending plugin.